**How Claude Code matches a `serverCommand` entry**

Administrators filter the MCP servers that Claude Code can load with two settings, `allowedMcpServers` and `deniedMcpServers`. A local server that runs over stdio is identified in either list by a `serverCommand` entry, which is a single array containing the command followed by its arguments:

```json
{ "serverCommand": ["npx", "-y", "@modelcontextprotocol/server-filesystem", "."] }
```

Claude Code takes the command and arguments from the server's configuration and compares them with this array. The comparison is exact: every argument must be present and in the same order. A server launched as `["npx", "@modelcontextprotocol/server-filesystem", "."]` fails to match because `-y` is missing, and one launched with `"--flag"` appended after `"."` fails because it has one argument too many.

One part of the configuration is outside the comparison. The server's `env` block, which holds its environment variables, is never compared, so `["node", "server.js"]` matches any server that runs that command whatever `env` values accompany it. This matters because some environment variables change what `node` loads at startup. An administrator who wants to choose those values defines the server in `managed-mcp.json`, the file that deploys a fixed set of servers.

Exact matching has opposite effects in the two lists. In an allowlist it is strict, since a small variation in the command no longer matches the entry. In a denylist it is weak, since the entry blocks only the command it spells out and the same server still loads under a different command. Limiting what can run therefore calls for the allowlist: list each permitted local server in `allowedMcpServers` by command, list each remote one by URL, and set `allowManagedMcpServersOnly: true` in managed settings so that only the managed allowlist counts.